`max_tokens` should be large when Claude Opus 4.7 runs at `xhigh` or `max` effort (effort being the `output_config.effort` setting in the Messages API that controls how many tokens the model spends). A generous limit gives the model room to think and act across subagents and tool calls. Starting at 64k tokens and tuning from there is a reasonable default.